A setup technician is tired of job swaps that look effortless on paper and then cost him time retooling. The `daily-production-report` skill in Anthropic's Claude for Manufacturing plugin addresses this in its rules for reschedule proposals.

A proposed move must say which job, from where and to where, plus the changeover it implies: what the receiving cell was running before and what switching it costs. The skill's file `reschedule-scope.md` says a move that reads as free because nobody named the changeover is not a checked move. Its example begins: "Run 4471 on cell B instead of cell A; cell B was running 4390's finishing pass, so this costs a changeover — call it 40 minutes on this tooling."

Where the changeover cost genuinely can't be estimated, the proposal says so explicitly rather than silently dropping it.